Hana publishes a Claude Code plugin that ships helper files in a `bin/` folder. Her automated check kept failing because the strict validation step objected to them.

Claude Code 2.1.346 changed `claude plugin validate` to report files in a plugin's `bin/` folder as a note rather than a warning. As a result, `--strict` no longer fails on them. Once her check uses 2.1.346, those files still get mentioned but don't fail the run.

The same release also helps when she removes test installs. It added a warning to `claude plugin uninstall` and to `/plugin` when a plugin's saved options or secrets may not have been deleted. The warning says what to do next, so Hana can follow it if it appears.